**Q: My notes say Claude Duet is still in research preview and that Anthropic's safety write-up for it hasn't changed since launch. Is that current?**

Both parts are out of date. Anthropic first published "Claude Duet safety, privacy, and security" on October 23, 2026, when Claude Duet, its proactive agent, launched in research preview. The post was updated on December 10, 2026, and by then Claude Duet was out of research preview. That revision covered features added since October, such as the ability to take control of Claude Duet's browser. It also brought the post in line with how approvals, sign-in and payments worked as of the December update.